**How do I block a delete command in Claude Code even if the built-in rm check wouldn't notice it?**

Write a deny rule that matches the command. Claude Code's critical-path check, which examines `rm` and `rmdir` commands for protected targets like the filesystem root or your home directory, can miss some commands. A deny rule doesn't depend on that check. When the rule matches, the command is blocked, whether the check flagged it or not.

One caveat matters if you use mods. A mod that you installed can still approve some of the calls that a deny rule matches, so a deny rule isn't absolute in a setup that includes one.